A bookkeeping assistant attaches the customer's spreadsheets to every request, just in case a calculation comes up. The developer finds execution time being charged on requests where Claude only answered a general question and ran no code.

This follows from how the Claude API bills the code execution tool. When it is used without `web_search_20260209` (or later) or `web_fetch_20260209` (or later), billing is by execution time. If files are included in the request, that time is billed even when the tool is never called, because the files are preloaded onto the container.

The fix is to include the spreadsheets only on requests that may need them. Execution time has a minimum of 5 minutes, and usage beyond the organization's 1,550 free monthly hours costs $0.05 USD per hour, per container.